**Q: I assumed Outcomes in Claude Managed Agents only handles pass/fail checks, like whether a link loads. My task is judged on quality, which is a matter of taste. Am I out of luck?**

No, subjective quality works with Outcomes too, on one condition: the rubric has to pin down the bar. In this Managed Agents beta feature, the rubric is the text you write that spells out what "done" looks like and how to verify it, and a separate grader agent checks the writer agent's output against it after each turn.

Attention-to-detail and exhaustive-coverage tasks remain the clearest fit. For a quality judgment, your job is to state the standard precisely enough in the rubric that the grader can check the work against it.